To learn which server a file came from when Claude downloaded it through a connector, check the import record in the Compliance API feed. You get scheme, host and port only, with no path or query. Where the hostname might embed a key or token, you see either the matching entry from the connector's host list (like "*.example.com") or "credential-redacted.invalid". Organizations with a customer-managed key get null. The value sits in `source_origin` on the `claude_file_imported` activity.